**Q: As an admin of Claude Desktop on third-party (3P), what will users see in their own web tool settings after I restrict the tools?**

Your configuration sets the minimum. With `WebSearch` or `WebFetch` set to `"ask"` in `builtinToolPolicy`, the user can pick only **Always ask** or **Blocked**, next to the line **Restricted by your admin**. With the tool listed in `disabledBuiltinTools`, it has no row, so there is nothing to set.

Two exceptions apply. The **Web fetch** row stays while you route Web Fetch through your own MCP server. If you remove a tool from one part of the app only (the Claude tab or Code), the **Plugins** page keeps its row, and the **+** menu leaves the row out in the part where you removed it.